For questions about credit memos in Tabs, an AI assistant such as Claude has three tools available: `credit_memos_by_invoice`, `credit_memos_list` and `credit_memos_get`. Payments have two, `payments_list` and `payments_get`, and invoices also have two, `invoices_list` and `invoices_get`. These seven tools come with the Tabs MCP connector, a Model Context Protocol integration in the Claude marketplace on claude.com.